New models get released, the Claude API gains features, and Anthropic's SDKs (software development kits) change, so knowledge about writing Claude API code has to keep up. Anthropic says that one resource follows these changes and covers each new model release and API feature as it arrives. That resource is the claude-api skill, available in Claude Code and in partner tools that bundle it.